After handing a long contract review to Claude Fable 5, a paralegal worries that she won't learn about a wrong turn until the whole job is finished. Claude Cowork, Anthropic's agentic AI system for knowledge work, lets her watch the plan while Claude works. A panel beside the conversation lists what Claude intends to do, then the files it is reading and writing and the tools and skills it is using. Skills are procedures that a team has taught Claude.

Anthropic's July 16, 2026 article describes this panel as the chance to catch problems and redirect early. A mistake she would otherwise find in the finished output shows up instead as one wrong step in the plan. She can correct the plan in one sentence, and Claude adjusts without starting over.